The Address Books tag of the Zoom Contact Center API covers more than books and their contacts. As inventoried by the Zoom plugin for Claude, it also manages custom fields and address book units, and each of the two has list, create, get, update and delete operations. One further GET operation lists the custom fields of a given contact.

```
/contact_center/address_books/custom_fields
/contact_center/address_books/units
GET /contact_center/address_books/contacts/{contactId}/custom_fields
```